Claude.ai accepts file uploads in two ways: the user clicks the (+) button in the chat bar to browse their files, or drags and drops files into the chat box area. For turning research into a presentation, the required context to upload is the research paper, any research data files and the assignment rubric. With these materials, Claude can create structured outlines and visual presentation elements from the work.